**Four places a document's data can come from**

Four kinds of origin exist for a document in the user message that a deployment sends to new sessions. A previously uploaded file is identified by `file.file_id`, plain text content is carried in `text.data`, an address to fetch is given in `url.url`, and encoded data falls under `base64`. All four are read-only attributes of `source`, located at `initial_events.user_message.content.document.source` in the `anthropics/anthropic` Terraform provider's `anthropic_beta_deployment` data source.

```text
initial_events.user_message.content.document.source
  base64
  file
    file_id
  text
    data
  url
    url
```